**Spotting the component that weighs most on every session**

To learn which skill, agent or command of a Claude Code plugin contributes the most tokens to all sessions, compare the components' always-on shares. Keep that apart from on-invoke cost, which is the component's body: it loads only on a run, and the cost recurs whenever a skill or agent fires. Both numbers sit side by side in the per-component table printed by the shell command `claude plugin details`, and the always-on column is the one that identifies the heaviest component.